Email domain decides who must sign in to a Claude organization through single sign-on (SSO): enforcement covers addresses on an enforced domain. Being skipped by SCIM directory sync gives no way around that requirement. The one account that SCIM reconciliation leaves untouched still has to authenticate through SSO whenever its email falls on an enforced domain, and that account is the organization's Primary Owner.